**Q: After I delete a project document with the Claude Compliance API, what comes back to tell me it worked?**

You receive a `DocumentDeleteResponse` object from `DELETE /v1/compliance/apps/projects/documents/{document_id}`. Two of its fields tell you what happened:

```
type: "claude_project_document_deleted"
claude_project_document_id: string
```

The `type` field is a constant string that confirms the deletion, and its value is `"claude_project_document_deleted"`. The `claude_project_document_id` field gives the ID of the project document that was deleted, so you can see which document the confirmation refers to. The object also includes an `id` string with the same value as `claude_project_document_id`, but `id` is deprecated.